**Q: I use Claude Code in VS Code with Claude in Chrome enabled by default. It looks like auto mode no longer checks with me before browser actions. Is that intended?**

Yes, that is the behavior Claude Code 2.1.349 introduced for VS Code. When Claude in Chrome is enabled by default, it follows the session's permission mode. In practice, auto mode and bypass mode no longer ask before browser actions. The condition matters: the change is stated for the case where Claude in Chrome is enabled by default, which is your setup.